Felix saved a bookmark into the middle of a transcript so that his sync job could revisit a turn whose text had not appeared yet. On the second pass the turn is nowhere on that page, and his lookup by message identifier finds no match.

His job uses the Compliance API endpoint `GET /v1/compliance/apps/sessions/local/{local_session_id}/messages`, and the turn was a placeholder with the reason `not_yet_available`, which marks recent content that storage did not return. A page cursor he already holds may not return that turn again, so the recheck must read the session from its first page, with no `page` parameter:

```bash
curl https://api.anthropic.com/v1/compliance/apps/sessions/local/$LOCAL_SESSION_ID/messages \
    -H 'anthropic-version: 2026-10-21' \
    -H "Authorization: Bearer $ANTHROPIC_COMPLIANCE_API_KEY"
```

He then follows `next_page`. When the content arrives, its messages can have different `id`s from the placeholder, so matching on the placeholder's `id` is unreliable. The content is also not guaranteed to arrive.